**Dividing the work: operator and database administrator in a Kubernetes restore**

A Kubernetes restore of self-hosted Claude Managed Agents needs a database administrator login, which is used to create, rename and delete databases. When a different person holds that login, a written handoff keeps the load step orderly. Here is one with invented names.

**The operator gathers.** Yusuf prepares the old release's archive and settings and turns off idle cleanup. He opens the server values file and looks for `migrate.database.url`. It isn't set, so he falls back to `database.url`, whose connection string names the database `agents` and the role `agents_app`.

**The administrator checks capacity.** Lena confirms there is disk space for two databases, since `agents` stays until someone deletes it.

**The administrator creates.** Connected to the `postgres` database, Lena fills in the pattern `CREATE DATABASE <database>_restored OWNER <role>;`:

```sql
CREATE DATABASE agents_restored OWNER agents_app;
```

Because `agents` restricts `CONNECT`, she repeats that restriction on `agents_restored` at once. Otherwise any PostgreSQL role could connect and read live session text. Default privileges would need the same treatment.

**The operator loads.** Yusuf asks Lena for the database server's major version and picks a `pg_restore` that matches it. He edits the connection string so that it names `agents_restored`, carries no password (he will be prompted), and refers to a certificate copy on his own machine. Then he runs:

```bash
age -d -i cma-backup.agekey cma_server-<old-version>.dump.age \
  | PGSSLMODE=require pg_restore -d '<connection-string-for-restored-database>' --no-owner --exit-on-error
```